Claude Tag setup belongs to a Primary Owner or Owner; the Admin role can't configure its access or channels. After the Claude app is installed, the Primary Owner or Owner provisions Claude's identity, connects the organization's tools and repositories, and chooses the channels Claude Tag can work in. Once a channel is ready, team members have nothing to set up individually. Claude Tag is the Slack integration in beta on Team and Enterprise plans.